**When a Claude Code skill sets its own `model`, do subagents and compaction switch too? And if a subagent falls back to another model, what do its children run on?**

Claude Code 2.1.330 (November 20, 2026) changed both behaviors.

For skills that Claude runs with a `model` setting, subagents, forks, compaction and `/recap` stay on the session's model. Skills with `context: fork` were excluded from this change.

A subagent's model fallback, on the other hand, was changed to carry over. Once a subagent has fallen back, the forks it then starts run on the fallback model, and so do agents it starts that have no model of their own. The agents those start use its Bedrock region.